**Windows, C++, Zoom Meeting SDK. How do I wire up a handler for breakout rooms starting?**

Include `meeting_breakout_rooms_interface.h`, subclass `IMeetingBreakoutRoomsEvent`, and override `OnBreakoutRoomsStartedNotification(const wchar_t* stBID)`. Then fetch an `IMeetingBreakoutRoomsController` from `pMeetingService->GetBreakoutRoomsController(nullptr)` and register your subclass through `SetEvent()`. This is the setup in the breakout rooms reference of the partner-built Zoom plugin in anthropics/knowledge-work-plugins.

```cpp
#include "meeting_breakout_rooms_interface.h"

class MyBreakoutRoomsEvent : public IMeetingBreakoutRoomsEvent {
public:
    void OnBreakoutRoomsStartedNotification(const wchar_t* stBID) override {
        // Handle breakout rooms started
        wprintf(L"Breakout rooms started: %s\n", stBID);
    }
};

IMeetingBreakoutRoomsController* pController = 
    pMeetingService->GetBreakoutRoomsController(nullptr);

pController->SetEvent(new MyBreakoutRoomsEvent());
```